Priya is building a welcome flow with the TypeScript Claude Agent SDK. It asks new users what job they do. Her handler crashes when someone approves the prompt but picks nothing, because it assumes a job title always comes back.

The `ShowOnboardingRolePicker` tool returns the user's selection, and both fields of its output are optional:

```typescript
type ShowOnboardingRolePickerOutput = {
  role?: string;
  dismissed?: boolean;
};

function describe(out: ShowOnboardingRolePickerOutput) {
  if (out.role !== undefined) return `Role: ${out.role}`;
  if (out.dismissed) return "Picker closed";
  return "Approved without a role";
}
```

Her handler needs three branches. `role` is present when the user picked a role chip or typed a role of their own. `dismissed: true` means the user closed the picker. An empty object, `{}`, means the user approved the call without choosing a role, which is the case that broke her code.